**Q: Someone on my team wants to tag our Anthropic Workspaces with keys like `anthropic-team`. I think that prefix is off limits. Am I right?**

You are. Tag keys on a Workspace may not begin with `anthropic`, so `anthropic-team` would break the rule, while a key such as `team` would not. Tags are user-defined key-value pairs in which both the key and the value are strings. In the Anthropic Terraform provider, the `anthropic_workspaces` data source returns them for each Workspace as `tags`, a read-only Map of String inside `items`:

```hcl
data "anthropic_workspaces" "all" {}

output "tags_by_workspace" {
  value = { for w in data.anthropic_workspaces.all.items : w.id => w.tags }
}
```